**How to use the Code Simplifier plugin**

Code Simplifier, found in the Claude plugin marketplace on claude.com, is an autonomous agent whose job is to make code clearer, more consistent and easier to maintain while keeping all of its original functionality and behavior. Its marketplace listing describes two ways of putting it to work.

**Let the agent act proactively.** Code that was recently modified is the agent's focus. It works on those sections proactively and makes targeted improvements to them.

**Ask the agent directly.** A user can also point Code Simplifier at specific files or code sections for review. The listing offers two sample prompts:

- "simplify this component"
- "refine the recently changed functions for clarity."

The first prompt names a single piece of code. The second covers a group of functions selected by how recently they changed, and it states the goal of the review.

**Know which conventions the agent follows.** The listing says that Code Simplifier follows established coding standards, and it names three as included among them. One is ES modules, the standard JavaScript module format. Another is function declarations with explicit returns. The third is best practices for React, the library for building user interfaces out of components. Because the listing introduces these three with the word "including," they are examples of the standards and are not presented as the complete set.